**Timeline of a sample session built on the Zoom Video SDK for Web**

This sequence follows one user through an illustrative session, using calls from the Video SDK for Web guide in the partner-built Zoom plugin in Anthropic's knowledge-work-plugins repository. The client has already been created and initialized.

**First, the join.** The app runs `await client.join(topic, signature, userName, password)` inside try/catch. If the call fails, the guide's pattern switches on `error.type`. It treats `INVALID_PARAMETERS` as invalid join parameters, `INVALID_OPERATION` as a duplicate operation and `INTERNAL_ERROR` as an unavailable service, logging `error.reason` for each. Anything else reaches the default case, where the entire error is logged.

**Next, audio begins.** With the join complete, the app gets the media stream from `client.getMediaStream()` and runs `await stream.startAudio()`. The user later mutes with `await stream.muteAudio()` and unmutes with `await stream.unmuteAudio()`.

**Then another participant shares a screen.** The app has registered a handler for the `active-share-change` event. It shows the share on a canvas when `payload.state` is `'Active'` and stops the view otherwise.

```javascript
client.on('active-share-change', async (payload) => {
  if (payload.state === 'Active') {
    await stream.startShareView(canvas, payload.userId);
  } else {
    await stream.stopShareView();
  }
});
```

**During the share, the user reacts.** Data goes over the command channel through `commandClient.send()`. The guide's sample payload is a JSON-stringified reaction.

```javascript
const commandClient = client.getCommandClient();
await commandClient.send(JSON.stringify({ type: 'reaction', emoji: '👍' }));
```

**Last, audio ends.** The app calls `await stream.stopAudio()`, the counterpart of `startAudio()`.